Reliability and speed were the goals of an under-the-hood rebuild that Anthropic shipped on April 14, 2026. The same release changed how output reaches the user, with responses now streaming in while Claude is generating them. Both changes belong to the redesign of the Claude Code desktop app.